An RCP exception for Anthropic's AWS account is needed when an AWS organization uses resource control policies (RCPs) to block outside accounts. Anyone planning Enterprise Frontier Safeguards (EFS, beta) on Claude Platform on AWS in such an organization should ask for the exception early. Another decision belongs to the same planning stage: which cloud account and which region will hold the bucket, both chosen before setup starts.